**Where do the preinstalled Claude Desktop SSH programs live on a host?**

*I just inherited some Linux hosts that were prepared for Claude Desktop SSH remote sessions. Which folder holds the preinstalled files?*

Look in `/usr/libexec/claude-desktop-ssh`. For an SSH remote session, Claude Desktop runs two programs on the host, a remote server and the Claude Code engine, and on a prepared host the preinstalled versions of both are kept in that folder. Expect to find more than one version there, since new releases are installed beside the old ones for devices that haven't updated yet. Leave an old version in place until every device has updated and nothing runs from its files.